**Q: For the weekly meeting summary, the deal-tracker skill in Anthropic's investment-banking plugin looks ahead two weeks on milestones, doesn't it?**

Yes, upcoming milestones cover the next 2 weeks. That is one of five items that the deal-tracker skill in anthropics/financial-services has Claude provide for each active deal in its Weekly Deal Review step. The full set is a one-line status update, key developments this week, upcoming milestones (next 2 weeks), blockers or risks, and action items for next week. The time windows differ: developments cover the current week, action items cover the following week, and only milestones use the two-week horizon. The summary is generated for weekly team meetings.